**Q: I assumed Bigdata.com in Claude just scrapes recent free headlines. Is that about right?**

No, the Bigdata.com listing in the Claude marketplace describes something different. It says Bigdata.com grounds financial research in licensed, cited content, and that this content spans 25+ years, so it is not limited to recent material. On the news side, the listing counts 300+ premium news sources and names two of them, Benzinga and MT Newswires. These figures and descriptions are the listing's claims: licensed content, a history of more than 25 years, and over 300 premium news outlets, with citations attached to what the research draws on.